Removing a Claude Tag channel with Terraform normally requires turning Claude off first with `enabled = false`, but one case reverses that advice. In that case the beta Claude Tag API (Claude Enterprise organizations only) rejects setting changes, along with channel setup and Bundle attachment, yet it removes a channel where Claude is still on. Leave `enabled` untouched and go straight to removal. These limits apply under a restricted compliance configuration, such as zero data retention.